High-risk trials get a monitoring visit monthly or quarterly, moderate-risk trials quarterly or semi-annually, and low-risk trials semi-annually or annually, with enrollment rate also affecting the frequency. These periodic visits sit between two fixed ones: site initiation, held before anyone is enrolled, and close-out, held once the final participant has completed the study. This schedule is the Monitoring Frequency guidance that the clinical-trial-protocol skill, in Anthropic's GitHub repository anthropics/healthcare, gives for Section 10.7 of a generated protocol.